**We start SSH sessions through our own launcher on each host. Must the host's Claude Code match the exact version that Claude Desktop asks for?**

Not anymore. For third-party (3P) deployments, Claude Desktop v19.28495.1 (2026-12-15) changed SSH sessions that start through your own launcher on the host so that they accept an older Claude Code. Two limits were set: it can be up to ten releases older than the version Desktop asks for, and it can't be older than 2.1.341.

The tolerance isn't automatic for launchers based on Anthropic's sample. If you built yours from that sample, update the launcher to make use of the change.